**Q: What's the difference between the raw data pipe and the raw data pipe delegate in Zoom's Linux Video SDK? The names look almost identical to me.**

They are two separate raw data interfaces. `IZoomVideoSDKRawDataPipe` is the pipe for raw video and share data. `IZoomVideoSDKRawDataPipeDelegate` is the sink for that data, meaning the receiving end. Both cover video and share alike, so neither class is limited to one of the two. The Zoom plugin in the anthropics/knowledge-work-plugins repository describes them in its Zoom Video SDK Linux API reference as "Video/share raw data pipe" and "Video/share raw data sink".